Noor, a novelist with an Ultra subscription, began handing Claude longer jobs such as reorganizing her chapter notes. She had already made a choice about whether her conversations could be used to improve Claude, and she went looking for a second switch that covered these task sessions.

The control she needs is the one she already knows. On Pro, Max, and Ultra plans, whether Cowork conversations are used to improve Claude follows the **Help improve our AI models** setting. To check or change it, Noor opens **Settings > Privacy**, which is also reachable at claude.ai/settings/data-privacy-controls, and looks at that option. Whatever she selects there is what her Cowork conversations follow.

The rule as described applies to those three plans, so it covers a friend on Pro or Max in the same way.